The pairing engine for a chess tournament app has been under construction by a Claude Fable 5 agent since Monday. The prompt ends with "double-check your work," and the agent does look over its own code. Still, the developer finds a tiebreak rule from the specification that was implemented wrongly early on and never caught.

A long-running prompt for Claude Fable 5 should make self-verification explicit, and it matters who does the checking. Separate verifier subagents, helper agents that start with fresh context, tend to outperform self-critique, in which the builder reviews its own output.

The developer replaces the vague closing line with an instruction that has the agent set up a checking method, run it at a stated interval during the build, and use subagents to compare the work against the tournament specification.